A crossword app gives hints from Claude, and its Rust backend searches error text for the word "limit" to decide when to show "Busy, try again soon". The check is fragile, and it says nothing about other failures.

The Anthropic Rust SDK (beta) makes failures matchable. A failed call returns a `CallError`: the `Api` variant is an error from the API, and the `Decode` variant means that the response didn't match its type.

```rust
match client.messages().create(params).await {
    Ok(message) => println!("{}", message.text()),
    Err(CallError::Api(error)) if error.kind() == ApiErrorKind::RateLimit => {
        eprintln!("Rate limited: {error}");
    }
    Err(CallError::Decode(error)) => eprintln!("{error}"),
    Err(error) => return Err(error.into()),
}
```

Comparing `error.kind()` with `ApiErrorKind::RateLimit` replaces the text search, and that arm is where the "Busy" notice belongs. The last arm passes everything else up to the caller.